`pairwise` is the subject type that applies to your app in signing in with Claude (beta). The discovery document names it in `subject_types_supported` next to a second value, `public`. That second entry doesn't describe what your app gets: the `sub` it receives is pairwise in every case. Code that handles the `sub` claim for Claude sign-in can be written for a pairwise value.